A secure proxy manages GitHub authentication for Claude Code cloud sessions, the sessions that work on a user's GitHub repository inside an isolated virtual machine on cloud infrastructure. Because authentication goes through this proxy, the user's credentials never exist directly in the environment where Claude is working.